An IT or information security team reviewing Claude before launch may ask whether the organization's data feeds into model training. By default it does not: that data is left out of the training of Claude models. This default applies to organizations on Claude Enterprise, where it is counted among the security and compliance features built for enterprise environments.